`permissions.blockWritesOutsideWorkingDirectories` makes the `Write`, `Edit`, and `NotebookEdit` tools in Claude Code refuse any path outside your working directories, except for some of Claude Code's own files. The refusal holds in every permission mode, `bypassPermissions` included. Shell commands, MCP tools, and the programs that hooks run aren't limited by it, and sandboxing is the way to restrict where shell commands write. The key requires Claude Code v2.1.314 or later.

```json
{
  "permissions": {
    "blockWritesOutsideWorkingDirectories": true
  }
}
```